Collectors on a wine-cellar inventory site are already logged in when they see a new option to use their Claude account next time. The first draft is a plain link in the account menu.

A link is the wrong starting point for adding Sign in with Claude (beta) to a logged-in account. Someone can trick a collector's browser into logging in to the wrong account, for example with an emailed sign-in link. If the site links Claude to that account, the collector's later sign-ins go there.

The site starts the sign-in from a `POST` form instead. Its cross-site request forgery (CSRF) protection covers the form, using a token tied to the session. The form shows the account's verified email address so the collector sees which account it is. Other sites must not be able to show the form in a frame.